**Can't I just leave the version off when I run an MCP reference server?**

*I've always typed the bare package name. And if I do pin it, I assume I can then forget about it.*

Neither habit is right. When you run a Model Context Protocol (MCP) reference server with `npx`, `uvx` or `pip`, always specify an exact package version:

```bash
npx -y @modelcontextprotocol/server-memory@2.2.2
uvx mcp-server-git@2026.11.27
pip install mcp-server-git==2026.11.27
```

A pin also needs upkeep. Look at the package's npm or PyPI page to find the current version, and update the pin when a security fix is released. There is one limit to know about: the pin fixes the version of the server package, but it doesn't cover that package's dependencies.